**How do I get the rest of the records when a day of Claude Code analytics doesn't fit in one response? Do I send page=2?**

The `page` parameter takes a cursor token, not a page number. The Claude Code Analytics API (Admin API, on the Claude API) uses stable cursor-based pagination. Copy the `next_page` value from a response into `page` on the following request, keeping the same `starting_at`. Cursors are opaque, so pass them back as received.

```bash
# First request
curl "https://api.anthropic.com/v1/organizations/usage_report/claude_code?\
starting_at=2025-09-08&\
limit=20" \
  -H "anthropic-version: 2026-10-21" \
  -H "x-api-key: $ANTHROPIC_ADMIN_KEY"

# Next request, using next_page from the response
curl "https://api.anthropic.com/v1/organizations/usage_report/claude_code?\
starting_at=2025-09-08&\
page=page_MjAyNS0wNS0xNFQwMDowMDowMFo=" \
  -H "anthropic-version: 2026-10-21" \
  -H "x-api-key: $ANTHROPIC_ADMIN_KEY"
```